**I've been telling customers that the Linked billing spend cap is a hard ceiling, so a $200 cap means never a cent over $200. Correct?**

That overstates it. The spend cap in Linked billing (a Claude API beta) limits what your app can bill a customer's Claude organization each month, but the total can finish above it. Two behaviors cause this: the request that crosses the cap is still served, and requests that are already running are allowed to finish. With a $200 USD cap, the counted spend can land past $200. The overshoot grows when many requests run at once, so an app that sends a lot of parallel requests for one customer should expect a larger gap than one that sends them singly.